**"Amount due" on a Claude API invoice**

"Amount due" on a Claude API invoice equals the invoice total minus any applied balance, which is an existing account balance that was automatically put toward the invoice. This is the figure charged to the organization's payment method. For an organization that pays by bank transfer, it is the amount the organization sends.